**Giving a Terraform-managed agent its skills**

A Claude Managed Agents agent can be given two kinds of skill through Terraform: Anthropic skills and custom skills. Either kind is described with an identifier and a version, both optional strings named `skill_id` and `version`. The first kind goes in an `anthropic` block and the second in a `custom` block, each placed as an entry in the `skills` list of the `anthropic_beta_agent` resource. The custom ID below is a shortened example.

```terraform
skills = [
  { anthropic = { skill_id = "xlsx" } },
  { custom = { skill_id = "skill_01XJ5..." } },
]
```